**When the team needs a page to open**

A status page or dashboard is something people visit through a link. To get one out of Slack content, a user asks for a page, for instance with `@Claude build a status page from the open items in this channel and post the link here.` The result lives on claude.ai, its link appears in the thread, and later requests in the same thread update it. Access follows the Slack channel: whoever has access to the channel can open it. This is the hosted page option in Claude Tag.